**What generates the request I'm supposed to look for when verifying a Claude Enterprise MCP tunnel on Docker Compose? I was about to write a script that hits the connector URL.**

The verification procedure uses Claude as the caller. A member of your organization who has already clicked **Connect** on the tunnel's connector in claude.ai asks Claude to use one of that connector's tools. That tool call is the test traffic: it reaches your MCP server through the tunnel, and `mcp-proxy`, the stack's proxy service, records the server's response on a `request completed` line. Have the member pick a tool from the connector under test, because you'll identify the line by that connector's hostname in the `request_host` field.